# Bug Ticket: Upload Log Never Prints "no expiry" (Claude Files API, TypeScript)

**Component.** A logging helper that runs after each upload to the Files API, the Claude API feature that stores files for Messages API requests.

**Reported behavior.** Files uploaded with no expiry should be logged as "no expiry". In one older service that label never appears. The helper's check is:

```typescript
const label = uploaded.expires_at === null ? "no expiry" : uploaded.expires_at;
console.log(`${uploaded.id} ${uploaded.size_bytes} bytes, ${label}`);
```

Here `uploaded` is the object returned by the upload. Its `id` is the file ID later passed as `file_id`, `size_bytes` is the size in bytes, and `expires_at` says when the file expires.

**Cause.** The older service still sends the beta header `files-api-2025-04-14`. Requests carrying that header receive `expires_at` only when an expiry was set. For an open-ended file the field is missing from the response, so the strict comparison with `null` is false.

**Are the files themselves affected?** No. Expiry is optional. A file uploaded without `expires_in_seconds` stays until someone deletes it, and a file uploaded with that parameter stays until it is deleted or expires. The log line was the only thing wrong.

**Fix.** The Files API is out of beta, so the service moves to the current form. It upgrades `@anthropic-ai/sdk` to 0.119.0 or later, drops the header, and calls `client.files`:

```typescript
import Anthropic, { toFile } from "@anthropic-ai/sdk";
import fs from "fs";

const client = new Anthropic();

const uploaded = await client.files.upload({
  file: await toFile(fs.createReadStream("report.pdf"), undefined, {
    type: "application/pdf",
  }),
});
```

**Verification.** Through `client.files` with no beta header, `expires_at` is `null` for a file that has no expiry. The helper's check now matches, and this upload is logged as "no expiry".